**Q: We manage permissions with custom roles, and we had the Claude Science desktop app enabled for our scientists. Is there anything role-related I need to do for SSH now that Claude Science lives in Claude?**

Yes. An organization that uses custom roles and had the standalone Claude Science app turned on needs to turn on **Connect to SSH hosts** for every role that needs SSH. The easy mistake is to update only the roles that used the app. Roles that never had the app need it turned on as well if their members use SSH.

This step is in addition to the organization-wide **SSH** setting, which carries over from the app where SSH is available. Members also have to connect each of their machines again.